A founder without legal training has proposed edits to a supplier agreement. Asked whether an attorney has reviewed them, she says no, and adds that she does not know any.

For a user whose Role is Non-lawyer, the vendor-agreement-review skill in Anthropic's claude-for-legal repository (commercial-legal plugin) treats sending redlines as a legal act. When there has been no attorney review, it tells Claude to generate a one-page brief to bring to an attorney, covering the counterparty, the agreement type, the specific redlines proposed, the playbook positions behind each, the fallbacks, and what to ask before the package leaves.

To find a professional, the skill points her to her professional regulator for a referral service: the state bar in the US, the SRA or Bar Standards Board in England & Wales, the Law Society in Scotland, Northern Ireland, Ireland, Canada or Australia, or her jurisdiction's equivalent.